**Reading a builder chain: the Claude Managed Agents toolset in Java, one call at a time**

Nested builders hide their structure, so it helps to take this expression from the Anthropic Java SDK apart. It describes the agent toolset, the bundle of tools that a Claude Managed Agents agent carries. Every class in it lives in `com.anthropic.models.beta.agents`.

```java
var toolset = BetaManagedAgentsAgentToolset20260401Params.builder()
    .defaultConfig(BetaManagedAgentsAgentToolsetDefaultConfigParams.builder()
        .permissionPolicy(BetaManagedAgentsAutoPolicy.builder().build())
        .build())
    .addConfig(BetaManagedAgentsWebFetchToolConfigParams.builder().enabled(false).build())
    .addConfig(BetaManagedAgentsWebSearchToolConfigParams.builder().enabled(false).build())
    .build();
```

**The innermost object.** `BetaManagedAgentsAutoPolicy.builder().build()` stands for the `auto` permission policy, which needs Java SDK 2.63.0 or later. Nothing is set on its builder.

**The middle layer.** The policy reaches the toolset through an intermediate object. `.permissionPolicy(...)` is called on `BetaManagedAgentsAgentToolsetDefaultConfigParams.builder()`, and the finished default config is what `.defaultConfig(...)` on the toolset builder receives.

**The two `.addConfig(...)` lines.** The web tools do not share one settings class. `BetaManagedAgentsWebFetchToolConfigParams` covers `web_fetch`, and `BetaManagedAgentsWebSearchToolConfigParams` covers `web_search`. Both builders accept `.enabled(...)`, and each result is attached with an `.addConfig(...)` call of its own. Passing `false` twice, as here, switches both tools off.

**What the policy line commits you to.** Under `auto`, a tool call can stop and wait for approval. The reply comes from your application, specifically from the loop that streams the session's events. That loop therefore needs a rule for paused calls. If no person is watching the run, it answers `deny`. A loop that sends `allow` for every paused call is never acceptable, whether the run is watched or not.